An Amazon seller of kitchen tools sees his ad spend climb while sales stay flat, and he suspects some search terms and product placements are eating money. He has no time to sort through them by hand. The Adspirer plugin on the Claude marketplace lists this work under campaign optimization. According to its listing, Adspirer handles keyword research and match types, harvests the search terms that convert, and prunes the negative keywords, ASINs (Amazon's product identifiers) and placements that drain budget. It also manages bids and budget pacing and shifts money toward what converts. For this seller, that means the cleanup of draining ASINs and placements and the reallocation toward converting terms are tasks the listing says Adspirer takes on.